Over several years, a network administrator at a publishing company has set up traffic rules, log collection and monitoring tools for everything that runs on the company's servers. When a team proposes an agent that edits code repositories, she wonders whether she must rebuild all of that somewhere else.

Anthropic presents this as a benefit of self-hosted sandboxes for Claude Managed Agents, released in public beta on May 19, 2026. A self-hosted sandbox lets the agent execute tools on infrastructure the customer controls or with a managed sandbox provider. Anthropic says that inside the customer's perimeter, network policies, audit logging and security tooling are already in place, and that files and repositories don't leave. By that account, the agent's tool execution happens where her existing rules and logs already sit, and the repositories stay put.